**What the `ofid_` ID does and how long it lasts**

The `ofid_` reference ID from a failed connector connection or sign-in on claude.ai lets Anthropic trace the exact failure on its side. The ID is time-limited. A developer whose Model Context Protocol (MCP) server produced the error should therefore report it soon after the failure happens, including the ID in an issue on the `anthropics/claude-ai-mcp` GitHub tracker once the connector diagnostic checklist has found no cause.